**`compact-2026-09-04` on the Claude API, by model family**

`compact-2026-09-04` is the beta header for on-demand compaction, in which a request with the `compaction` parameter returns a conversation summary. On the Claude API, the Messages API offers this beta for:

- Claude Opus 5.6, 5.5, 5, 4.8, 4.7 and 4.6
- Claude Sonnet 5.6, 5.5, 5 and 4.6
- Claude Haiku 5.5
- Claude Fable 5.2, 5.1 and 5
- Claude Mythos 5.2, 5.1 and 5, plus Claude Mythos Preview